**User, Owner and Primary Owner in Claude for Government**

Claude for Government organizations have exactly three roles.

- **User**: can use the Claude products and has no admin access.
- **Owner**: can open the organization admin portal and manage the organization's users, seats and settings.
- **Primary Owner**: has every Owner ability, and can additionally grant or remove the Primary Owner role and change a Primary Owner's seat tier (the setting that governs model access and usage).

No further roles exist, so there is no Billing role and no Developer role.